Elena's tool for a marina reports a failure on sunny days, because her code treats "no warnings" the same as "the weather service didn't answer". Boaters cannot tell a quiet day from an outage.

The `get_alerts` handler in the official weather server example for the TypeScript Model Context Protocol (MCP) SDK keeps the two cases apart. It uppercases the state code, requests the active alerts, and throws an `Error` only when the request returns no data:

```typescript
const stateCode = state.toUpperCase();
const alertsUrl = `${NWS_API_BASE}/alerts/active/area/${stateCode}`;
const alertsData = await makeNWSRequest<AlertsResponse>(alertsUrl);

if (!alertsData) {
  throw new Error(`Unable to fetch alerts for ${stateCode}.`);
}
```

`NWS_API_BASE` is `"https://api.weather.gov"`, and `makeNWSRequest` is a helper that returns `null` when the request fails. Having no active alerts is an empty list, not an error: the handler maps over `alertsData.features ?? []` and answers with text such as "No active alerts for CA."